Calling an AI project a pilot earns no exemption once real employee or customer data is involved. Such a pilot still goes through triage and receives the same classification it otherwise would. Where the resulting conditions call for an impact assessment, that assessment should be done for the pilot as well. This position is set out under the "We're just piloting" edge case of use-case-triage, the skill for classifying proposed AI use cases in the ai-governance-legal plugin of Anthropic's claude-for-legal repository.